Players of a chess-coaching app stare at a frozen screen while the coach studies their game. The developer wants a "working on it" indicator, and also hopes to save the coach's inner deliberation as bonus commentary.

The coach runs on Claude Managed Agents, where extended thinking is on by default and the session's event stream includes `agent.thinking` events. Such an event signals that thinking is progressing, which suits the indicator: show it when one arrives. The bonus commentary can't come from these events, because `agent.thinking` carries no thinking content.

To see the events for a given session, stream them from a shell with the `ant` CLI:

```sh
ant beta:sessions:events stream --session-id "$SID" --format yaml
```

An `agent.thinking` event without reasoning text in that output is working as designed.